Wei runs a research lab's tooling and asked for two weeks of Claude API token counts, but his export stops partway through the period. He has been shrinking the date range by hand and stitching files together.

The Messages Usage API (`usage_report/messages`) in Anthropic's Admin API paginates, meaning that it can deliver a result over several responses. Two response fields steer this: `has_more` and `next_page`. While `has_more` is true, Wei repeats the request with the same parameters plus `page` set to the `next_page` value. He stops when `has_more` is false or `next_page` is empty. In Python, with `url`, `headers` (carrying his Admin API key) and `params` already set:

```python
all_data, next_page = [], None
for _ in range(10):  # page cap
    current_params = params.copy()
    if next_page:
        current_params["page"] = next_page
    response = requests.get(url, headers=headers, params=current_params, timeout=30).json()
    all_data.extend(response.get("data", []))
    if not response.get("has_more", False):
        break
    next_page = response.get("next_page")
    if not next_page:
        break
```